**Expires** sets how long a Developer API key lasts, and the choice is final. It is selected in the Claude Console's **Create key** dialog, next to the key's name, **Linked account** and **Scope**. Once the key, a secret for calling the Claude API from code, has been created, its **Expires** value can't be edited, whether you want a longer lifetime or a shorter one.